A senior estimator opens an inquiry that the intake step advised the plant to pass on. She has reasons to want the work anyway and asks whether that advice closes the door.

It does not. The quote-build skill in Anthropic's Claude for Manufacturing plugin reads the intake form, the record of a customer's inquiry, which includes a `recommendation` field. Where `recommendation` is `no_bid`, the skill says it is a recommendation, not a decision.

Two conditions follow. Claude proceeds only if the estimator says to, so it does not start pricing a `no_bid` inquiry on its own. When it does proceed, it says so in the quote's assumptions. In this case, the estimator tells Claude to go ahead, the quote is built, and its assumptions note that it went forward on her say despite a `no_bid` recommendation.